**A problem, a draft or a dataset: which product fits**

Someone who has a problem to work through, a draft that needs pressure-testing, or a dataset that does not yet make sense can take any of the three into a conversation. The Anthropic product built for that exchange is Claude. Claude Academy sums up the role by calling Claude a thinking partner for big ambitions, and it names those three activities as things to do in conversation.